**Does `"allow"` trust one particular server address?**

*I vetted the remote MCP server in one marketplace plugin and set its tools to `"allow"` in Claude Desktop on 3P. That trusts only that URL, doesn't it?*

It doesn't. An `"allow"` tool permission matches the server's name, not its address. It therefore covers a server with that name in every plugin from your organization's marketplaces, whatever URL that server uses. To limit the addresses that plugin servers can use, set `allowedPluginMcpServers`. In that list, an entry with no path covers the whole host, so on a gateway that many servers share, enter each server's whole address.